Cutting a Claude token bill in half is possible when the work is high in volume and can run asynchronously, such as summarizing a large archive of support tickets. The 50 percent reduction covers what is sent to the model and also what the model generates. The service that provides it is the Batch API. A workload that needs fast mode's higher output speed has to run outside it, since the two features can't be used together.